A smaller domain does not by itself make a statement "strictly stronger"; whether it does depends on the quantifier being ∀ or ∃. To avoid a backwards strength claim, a verifier first identifies which of the two quantifiers governs the domain, and the recommended method is to speak the statement aloud with its quantifier stated explicitly. The math-olympiad plugin's verifier_patterns.md records this check as Pattern 58 under the title "Quantifier direction on domain size".